**Setup tokens on an MCP tunnel's page**

**Setup tokens** is the area of a Claude Enterprise MCP tunnel's page where an Owner (Owner or Primary Owner) creates a setup token for that tunnel. The Owner reaches the page from **Organization settings > Tunnels** in claude.ai. If setup fails the same way with the newly created token, contact your Anthropic account team. On a research preview tunnel, this guidance holds only for release 3.0.0 or later.